**Your spend** is a figure on the Claude Console's User profiles page, used with Claude Platform OAuth linked billing (beta). It reports the app owner's own cost for a profile's requests, measured before Anthropic applies any credits. When the linked customer pays for a request, that request raises **Requests** and **Tokens** and leaves **Your spend** unchanged. Neither the amount the customer paid nor the customer's rates are displayed on the page.